**Q: I'm totally new to this and don't have GoHighLevel or any CRM yet. Will the MakeBox salon plugin help me work out what I need?**

It has a component for exactly that. In Beauty Salon CRM by MakeBox, a plugin for Claude, `account-and-setup` answers questions about what the plugin requires in order to work: the MakeBox account, that account's plan, and a CRM (the system that holds client and appointment records). It is meant for situations like yours, where someone has no GoHighLevel or no CRM yet, and also for people asking how to start or how to connect a location. A CRM is necessary because the plugin is not one itself; it uses MakeBox CRM or your own GoHighLevel.